Five personas are available for describing the part that a contact plays at an account. They are the Champion, the Economic Buyer, the Technical Evaluator, the End User and the Gatekeeper, each with a short definition. Together they make up the Spark persona classification, which appears in the Contact Signals guide within the contact-research skill of the partner-built Common Room plugin for Claude.